**An empty POST that makes a pending bucket available**

No JSON payload is needed to get a pending storage bucket verified through `api.anthropic.com`. The request names the storage in its URL and sends four headers: a zero content length, the API version, the beta value `efs-2026-10-01` and the API key after `Bearer`.

```bash
curl https://api.anthropic.com/v1/organizations/external_storage/$EXTERNAL_STORAGE_ID/activate \
    -X POST \
    -H 'Content-Length: 0' \
    -H 'anthropic-version: 2026-10-21' \
    -H 'anthropic-beta: efs-2026-10-01' \
    -H "Authorization: Bearer $ANTHROPIC_API_KEY"
```

This command invokes the Claude API's beta Activate External Storage method, which leaves storage that is already available, active or draining unchanged.